Claim checkers in Anthropic's Clinical Trial Forecast skill may consult outside sources when they verify a forecast report's claims. For that reason each claim carries a second, public version of its wording. The step that produces both versions reads the report from a file and is called claim extraction. The prompt governing it is in `reference/inline_prompts.md`, inside the clinical-trial-forecast folder of the anthropics/life-sciences repository on GitHub.